**Admin API key scopes for spend limits**

An Admin API key authenticates calls to the spend limit and increase request endpoints of the Claude Enterprise Admin API (public beta, Enterprise plans with usage credits enabled). Requests go to the base URL `https://api.anthropic.com` and carry the key in the `x-api-key` header every time. The key holds one or both of two scopes: `read:spend_limits` is required for all GET endpoints, and `write:spend_limits` is required for POST and DELETE endpoints. Never share the key publicly or check it into source control.